L'Oréal built specialized agents for specific functions in its conversational analytics system rather than relying on a single model for all tasks. In this system, which answers employees' natural language questions about data, Claude acts as orchestrator. It routes calculations to a dedicated calculator agent, delegates product dimensions to a product master data agent, and sends geography queries to a geography master data agent. The Claude case study on L'Oréal adds that Claude also coordinates with semantic API agents and data retrieval systems.